For the fourth round in a row, a real estate agent's listing-writing skill mishandles the same test property. He suggests adding a hard rule that names that exact house.

The skill-creator skill in Anthropic's claude-plugins-official repository steers Claude elsewhere, under the principle "generalize from the feedback." A skill is meant to be used across very many different prompts, perhaps a million times. Claude and the user iterate on a few examples only because it is faster: the user knows them well and can judge new outputs quickly. A skill that works only for those examples is, in skill-creator's word, useless.

For a stubborn issue, it suggests branching out instead of adding fiddly overfitted changes or oppressively constrictive MUSTs. Claude might try different metaphors or recommend different patterns of working. Such attempts are described as relatively cheap, and one of them may land on something great.